**`group_type` on rate limits: rename it everywhere?**

Migrating Claude Admin API code to `2026-10-21`. I heard `group_type` is gone, so I'm about to find-and-replace it, including in my query strings.

**Answer:** Limit the change to the code that reads responses. In API version `2026-10-21`, the response field `group_type` gives way to `group.type`, meaning a `type` key inside `group`. You'll see this when you list organization rate limits, when you list workspace rate limits, and in the response you get after setting a workspace's rate limits.

The query parameter is a separate thing that happens to share the old name. On the rate-limit list endpoints it's still `group_type` and is unchanged, so keep your query strings as they are.